**If I never tell the Anthropic SDK which tracer provider to use, where do its spans go? And what's the C# way to choose?**

Without a setting, the spans go to the OpenTelemetry tracer provider that your application registered. A tracer provider is the object that creates spans and passes them to your exporter.

To pick the provider that receives the SDK's spans, C# uses `AddSource("com.anthropic.sdk.csharp*")`. The other languages have these forms:

- Python: `tracer_provider`
- TypeScript, Java, PHP: `tracerProvider`
- Go: `option.WithTracerProvider()`
- Rust: `OpenTelemetry::tracer_provider()`

In Python, where `provider` is a tracer provider that you created:

```python
client = Anthropic(open_telemetry={"tracer_provider": provider})
```

Passing `open_telemetry` like this overrides all `ANTHROPIC_OPEN_TELEMETRY*` environment variables.